Delays, stays, injunctions, rescission proposals, vacatur and amendments are the six things Claude looks for when there is a warning sign that a rule may not be in force. The places to look are the Federal Register docket, a connected research MCP tool, or web search when it is enabled. A rule confirmed as in force then goes on to be compared with the organization's policies. This procedure is laid out in policy-diff, a skill in the regulatory-legal plugin of Anthropic's claude-for-legal repository.